**Is only my upload retained, or the intermediate files too?**

*I understand that a spreadsheet I hand to Claude's code execution tool sticks around for a while. The scratch scripts and half-finished results vanish right after the run, though, don't they?*

Don't count on that. The retention period of up to 30 days is not limited to uploads. It applies to all data processed within the container environment, which includes your uploaded files, the execution artifacts and the outputs. The code execution tool does its work in sandbox containers on the server side, not on your machine, so a helper script Claude writes there counts as container data just as the spreadsheet does. One thing follows a different rule: files that code execution creates in the Files API persist until you delete them.